**`/v1/organizations/federation_issuers`: create and list**

The Claude API path `/v1/organizations/federation_issuers` serves two operations, and the HTTP method decides which one runs. A POST request is Create Federation Issuer, and a GET request is List Federation Issuers.

```
POST /v1/organizations/federation_issuers
GET  /v1/organizations/federation_issuers
```

Neither path includes an issuer ID. Both calls require an OAuth access token with the `org:admin` scope, and an Admin API key is not accepted for either of them.